**I want one conversation that Claude won't bring up later when it searches my history. I'm on the Free plan at home and a Team plan at work. Is there anything like a private window?**

Use an incognito chat, which is available to all Claude users: Free, Pro, Max, Ultra, Team, and Enterprise. When you start a new chat outside of a project, click the ghost icon in the upper right corner. The conversation is temporary, it isn't saved to your chat history, and Claude won't pull information from it when searching previous conversations.

Your work account has a caveat. On Team and Enterprise plan accounts, incognito chats are still included in standard data exports, and they follow your organization's data retention policies.